Authentication code in a project can prompt a recommendation for security-reviewer subagents, and a React project can prompt a recommendation for Playwright MCP. Both cases illustrate suggestions that depend on the specific tech stack found in a codebase. They are the two examples given in the claude.com marketplace listing of Claude Code Setup, a plugin that analyzes projects and recommends Claude Code automations.